**Is caching of tool output something I switch on in `BetaToolRunnerParams`? Using Claude from Go.**

It's set in the tool's handler, the function that produces the result. The Go SDK's tool runner (beta) builds the surrounding `tool_result` block, and that block's `cache_control` cannot currently be set through the runner. What you control is the inner content block your handler returns:

```go
return anthropic.BetaToolResultBlockParamContentUnion{
	OfText: &anthropic.BetaTextBlockParam{
		Text:         fmt.Sprintf("Found 3 documents matching: %s", input.Query),
		CacheControl: anthropic.NewBetaCacheControlEphemeralParam(),
	},
}, nil
```

`OfText` points to the text block, and its `CacheControl` field carries the prompt caching marker. Each handler therefore chooses whether its own output is marked, so add the field to tools that return large amounts of data.